Priya finished the guided demo in Anthropic's agent-sdk-workshop repository, where an agent writes briefings about companies. She wants to try building an agent the way the later exercises require, but she doesn't want to learn a new task and a new configuration style at the same moment.

The breakout for her is `00-warmup`, titled "Warmup — The Bridge". Breakouts are the workshop's exercises in which you assemble an agent from parts yourself. The warmup rebuilds the company-briefing agent from the guided demo. The task is the same and the companies are the same, so only the interface changes: the agent is now configured the breakout way, by choosing tool categories and sub-agents and editing the system prompt.

She starts it with:

```bash
./workshop breakout 00-warmup
```

Because she already knows how this agent behaves, she can compare each run with what she saw in the guided demo.